**Where the preview feature's name goes in a request**

The support assistant at a bicycle repair chain is written in TypeScript, and its maintainer has moved one call over to `client.beta.messages.create()`. She expected that change alone to turn on the early-access capability she wants, which is context editing.

One step remains. In the Anthropic TypeScript SDK, a particular beta feature of the Claude API is enabled by its beta header, a string that identifies the feature. The header goes in the `betas` array when the message is created. For context editing, the string is `context-management-2025-06-27`:

```typescript
const client = new Anthropic();
const response = await client.beta.messages.create({
  model: "claude-opus-5-6",
  max_tokens: 1024,
  messages: [{ role: "user", content: "Hello, Claude" }],
  betas: ["context-management-2025-06-27"]
});
```

To enable a different beta feature, she would put that feature's own header in the same `betas` field. Beta features are available ahead of general release.